Twenty tools appear on the Claude marketplace page for a contract review plugin aimed at legal teams. Between them they cover uploading and preparing a document, navigating its structure, listing defined and undefined terms, tracing cross-references, searching a vault, and reporting proofing results and issues. Names such as `get_list_of_defined_terms` and `get_issues_list` are among the 20, and the plugin they belong to is Definely.